# Briefing: where `@zoom/videosdk-react` lives and how it fits with the core SDK

**Subject.** `@zoom/videosdk-react` is the official React SDK that supplies hooks and components for putting Zoom Video SDK into React apps. The Zoom plugin for Claude documents it in a React hooks reference under `partner-built/zoom-plugin` in anthropics/knowledge-work-plugins.

**Repository.** The SDK's official home on GitHub is `zoom/videosdk-react`.

**Layout.** The file `src/index.ts` carries the main exports. Components sit in `src/components/`, and there are five:

- `VideoPlayerComponent` renders one participant's video stream.
- `VideoPlayerContainerComponent` is the required wrapper for video players.
- `ScreenSharePlayerComponent` renders screen share streams.
- `ScreenShareContainerComponent` is the required wrapper for screen share players.
- `LocalScreenShareComponent` is used for the local screen share preview in the reference's complete example.

**Relationship to the core package.** Adopting the React SDK leaves the core `@zoom/videosdk` available, because the React SDK was designed to run beside it. Hooks such as `useSession` and `useSessionUsers` handle common patterns like joining a session and listing its participants. Advanced features are reached through the underlying client, which `ZoomVideo.createClient()` returns. Chat and recording are the two cases that the reference shows, through `getChatClient()` and `getRecordingClient()`.

```tsx
import ZoomVideo from '@zoom/videosdk';
import { useSession, useSessionUsers } from '@zoom/videosdk-react';

// Use React hooks for common patterns
const { isInSession } = useSession(topic, token, userName);
const participants = useSessionUsers();

// Access the underlying client for advanced features
const client = ZoomVideo.createClient();
const chatClient = client.getChatClient();
const recordingClient = client.getRecordingClient();
```

In this code, `topic` is the session topic or ID, `token` is the JWT authentication token, and `userName` is the display name.